**Could a rejected setup call wipe the configuration of a Slack channel that's been running Claude Tag for months?**

A refusal doesn't clear it. When the channel is already set up, the Claude Tag API treats a setup request like an update. If the API refuses that request, the channel keeps what it stored, apart from the reply mode exception after a `409`.

The errors change too. You get an update's errors, so write your error handling for those instead of expecting the channel setup codes that a first-time setup returns, such as `slack_channel_set_up_settings_refused`. The outcome "set up with nothing stored" describes a new channel whose settings were refused. The Claude Tag API is in beta and is available to Claude Enterprise organizations only.